A university lab manager lets Claude open her department's sites with a single starred pattern. Subdomain pages load fine, yet the bare main address is refused.

In Claude Desktop on third-party (3P), specific domains are allowed by listing them in `allowedEgressHosts`, the egress allowlist:

```json
["docs.example.com", "*.example.corp"]
```

A wildcard matches one or more leading subdomain labels. `*.example.com` covers `a.example.com` and `a.b.example.com`, but it doesn't cover `example.com`, so the bare domain needs its own entry.

Before she adds more hosts, she should check who else uses them. A listed host that many organizations share, such as a cloud provider's API endpoint, is reachable from the agent's shell with any account's credentials. A command could then send data to an account outside the university. On a Claude apps gateway, and before Claude Desktop 19.28495.0, the key is named `coworkEgressAllowedHosts`.